**Step 30 of validate-plugins: external plugin validation**

Step 30 is the stage of the `validate-plugins` action in anthropics/claude-plugins-community that validates external plugins listed in a Claude plugin marketplace. It clones each plugin into an isolated temp directory and checks out the exact pinned SHA. The step then runs only `claude plugin validate`, which is a static manifest check. No code from the cloned repo is executed.